**A colleague says no Managed Agents setup can ever combine Dreams with zero data retention. Is it that absolute?**

Nearly, with a single exception. Dreams, the research-preview feature in which Claude reviews past sessions to curate an agent's memory store in Claude Managed Agents, are not eligible for zero data retention (ZDR). The exception is self-hosted Managed Agents under Legacy ZDR. Outside that arrangement, your colleague is right.

It helps to know how sessions behave here, since their transcripts are what a dream reads. Sessions are stateful resources, and a transcript persists until you delete it. If you want an old transcript gone, removing it is an action you have to take yourself.